How many revision passes a drafted proof receives in the math-proof siege skill depends on the shape of the proof tail. A SHORT tail gets none. A FULL tail gets as many as the REFINE_STEPS value specifies, with numbering that starts at refine_2 and continues through refine_3 onward. Every one of them is a separate launch of `math-proof-judge` given the REFINE BRIEF. In the lettering that `/math-proof:siege` uses, these passes make up step (f), refine.